**Self-Test: Four Scenarios From the Start of a Claude Eval Hill-Climb**

Each scenario takes place before round 1 of the `/claude-api hillclimb` workflow, which tunes a Claude-powered app through repeated runs of a fixed eval.

**1. The app's config names the intended Claude model. Is the served model now confirmed?**
No. The config records what was requested. Run one smoke case, a single trial request through the eval, and read `model` from the response. A silent server-side substitution would invalidate every comparison built on those runs.

**2. The headline score comes back far higher than anyone predicted. What is its status?**
It counts as a measurement bug until a manual cross-check says otherwise. That cross-check belongs in the plan as a regular step, so that catching a phantom result does not depend on someone happening to feel suspicious.

**3. The rubric, the criteria that the judge grades against, contained a mistake that is now fixed. Must the model under test answer every baseline case again?**
No. The baseline is re-graded in place by running only the judge over the stored transcripts. The same applies when the ground truth, the expected value for a case, is corrected. This work finishes before the first round.

**4. An agent's score depends on a lookup tool and on a store that it writes to. Name one quick probe for each.**
For the tool, confirm that it actually appears in the agent's tool list. For the store, write a value and read it back through the same path that the eval uses. A read through some other path does not test what the eval sees.